**Organization plugin marketplace limits**

Organization plugin marketplaces, which owners on Claude's Team and Enterprise plans use to distribute plugins to members, have these size and time limits:

- An uploaded plugin ZIP can be at most 200 MB, and the limit is enforced both client-side and server-side.
- Each manual marketplace holds at most 1000 plugins.
- Each marketplace synced from GitHub or GitLab also holds at most 1000 plugins.
- The sync timeout is 30 minutes per sync operation.